Two colleagues at a software company disagree about a change to their Google Ads campaigns. Their analyst proposes testing it, but has to settle how to divide the test, what result would count as decisive, what limits to set, and how to allow for sign-ups that get recorded late.

The `google-ads-experiments` skill addresses exactly these points. It belongs to Google Ads Optimizer, the plugin by Automations.app in the Claude marketplace, and it designs or interprets a Google Ads experiment. Its listed coverage includes the test split, the decision threshold, guardrails and conversion lag, which is the delay before conversions show up.

Because the skill handles both design and interpretation, the analyst could use it before launch to plan the experiment, and again once results exist to work out what they mean against the decision threshold.